The full resource name of a Google Cloud KMS key contains the project ID, location, key ring name and key name:

```text
projects/<your-project-id>/locations/<region>/keyRings/<your-keyring-name>/cryptoKeys/<your-key-name>
```

When you reuse an existing key as a customer-managed encryption key (CMEK) for Claude, those four values fill in the `gcloud kms keys update` command that adds the label `anthropic-org-<ORGANIZATION_UUID>=true`, with your Anthropic organization ID in lowercase. Once the key is labeled, you don't create a new one. The next task is granting Anthropic's service account access to the key.